**Building an allowlist of model IDs for our browser agent**

*I'm adding config validation so nobody sets an unsupported model. Need the exact strings, please.*

Fourteen models support the browser and computer toolsets, which are beta classes in Anthropic's Python and TypeScript SDKs. Grouped by family, the IDs are:

- **Opus:** `claude-opus-5-6`, `claude-opus-5-5`, `claude-opus-5`, `claude-opus-4-8`
- **Sonnet:** `claude-sonnet-5-6`, `claude-sonnet-5-5`, `claude-sonnet-5`
- **Haiku:** `claude-haiku-5-5`
- **Fable:** `claude-fable-5-2`, `claude-fable-5-1`, `claude-fable-5`
- **Mythos:** `claude-mythos-5-2`, `claude-mythos-5-1`, `claude-mythos-5`

That comes to four Opus models, three each for Sonnet, Fable and Mythos, and a single Haiku model. `claude-opus-4-8` is the only entry with a version 4 number. The chosen ID goes in the `model` parameter when you create the tool runner.